The monthly invoice from a cleaning company looks higher than usual to Declan, who manages an apartment building. Payment has not gone out, and he wants to know whether the amounts match what both sides signed.

He can use orla-recipe-bill-vs-contract, a skill in the Orla Finance Ai Recipes plugin listed on the Claude marketplace. It checks supplier bills against what was agreed in the contract before they are paid. Its checks include unit prices, which it compares with the contract prices and with any price review clause, along with extra charges and the arithmetic of lines and tax. These checks bear on Declan's question, since a higher total could come from a changed price, an added charge or a calculation error. The skill works on a file he attaches, or on live books when the Orla plugin is connected.